`content_block_stop` is the streaming event to look for before acting on a tool call from Claude Sonnet 5.6 with structured outputs or strict tool use. A call that lacks the event is unfinished: discard it, don't run it, and don't send it back. Such a stream can end with an `error` event. Short idle timeouts also need raising, because output comes in larger pieces and events can be up to 30 seconds apart.